Anselm maintains lab software at a materials testing company. An instrument vendor has shipped him a native C++ library, his application is written in C#, and he needs a dependable way to call one from the other. A colleague who once built a video app suggests an unexpected place to look.

The partner-built Zoom plugin in Anthropic's knowledge-work-plugins repository has a skill called `video-sdk/windows`, about the Zoom Video SDK for Windows. It points to an 8-pattern guide for wrapping native C++ libraries with C++/CLI, the wrapper approach it uses to connect native code to .NET. The skill labels the topic "Any Native Library → .NET", which is why it applies to Anselm's instrument library as well.

The patterns that the skill names are `void*`, `gcroot<T^>`, Finalizer, Strings, Arrays, Threading and LockBits. Anselm finds the full guide in the skill's `examples/dotnet-winforms/README.md`, at the anchor `#ccli-wrapper-patterns-for-net-integration`.